**Q: Before I send an analysis to leadership, what would the Data Analyst plugin's review step actually look at? Is it just a proofread?**

It is more than a proofread. The command is `/validate`, and the README of Anthropic's Data Analyst plugin (anthropics/knowledge-work-plugins) gives this illustrative workflow:

```
You: /validate [shares analysis document]

Claude: [Reviews methodology] → [Checks for survivorship bias in churn analysis]
       → [Verifies aggregation logic] → [Flags: "Denominator excludes trial users
          which could overstate conversion rate by ~5pp"]
       → [Confidence: "Ready to share with noted caveat"]
```

In the example, Claude reviews the shared analysis's methodology, checks a churn analysis for survivorship bias and verifies the aggregation logic. It flags a denominator exclusion that could overstate a conversion rate, then gives a confidence verdict on whether the analysis is ready to share. The specific findings are illustrative.